A plant-identification app deploys from GitHub Actions without a stored key, and its developer wants only the right job to get Claude API access. His draft identifies the repository by its name.

A Workload Identity Federation rule, which decides whose identity tokens are accepted, is pinned to a workload by matching `claims`: the repository, its owner, the branch or environment, and the event that started the run. Claims holding IDs are safer than names, since someone can reuse a name after a rename or a deletion. In Anthropic's Terraform provider, inside `anthropic_federation_rule`:

```hcl
match = {
  claims = {
    repository_id       = var.github_repository_id
    repository_owner_id = var.github_repository_owner_id
    ref                 = "refs/heads/main"
    event_name          = "push"
  }
}
```

The alternative, `subject_prefix`, suits an issuer that always writes the token's subject in the same format. GitHub Actions writes it in more than one, so claims fit here.